Per user, per IP address or per API key: these are three ways an API vendor may count requests against a rate limit, and vendors differ in which one they use. Knowledge of such differences gets built over months of debugging particular failure patterns instead of being designed in at the start, in Anthropic's telling. The observation appears in Anthropic's October 27, 2025 article titled "How to integrate APIs seamlessly."